Developers who want real-time web data in an AI application, or real-time web intelligence inside Claude Code, can find a plugin for that job in the Claude marketplace. It draws on four kinds of API: search, extract, crawl and research. What it adds to Claude Code is a suite of skills, and a command-line tool does the work behind them. The plugin is called Tavily, and the tool is the Tavily CLI.